Release manager Fatima needs Claude Code to work on a long-lived branch called `release-2024` in a separate folder, away from her main checkout. She saw a setting named `worktree.baseRef` and planned to type the branch name into it.

That setting can't hold a branch name. In Claude Code, `worktree.baseRef` controls the starting point for a new worktree, a separate working directory that shares the repository's history, and it accepts exactly two values: `"fresh"`, which uses the default branch on the remote, and `"head"`, which uses the current local `HEAD`.

To begin from a specific existing branch, Fatima creates the worktree with git directly, using `git worktree add`. If she places it outside `.claude/worktrees/`, Claude Code's periodic cleanup sweep leaves it in place, and she removes it herself with `git worktree remove` when the release work is finished.